`rawBody`, the value passed to `UnwrapWebhookParams.builder().body(rawBody)`, has one requirement when a Claude Managed Agents (beta) webhook is verified with the Anthropic Java SDK: it must be the request body as it was received. A version that has been parsed and then serialized again is not the right input.

```java
var webhookEvent = client.beta().webhooks().unwrap(UnwrapWebhookParams.builder()
    .body(rawBody) // as received, not re-serialized
    .headers(Headers.builder().putAll(requestHeaders).build())
    .build());
```

The `unwrap` call checks the signature and timestamp and does the parsing itself.